`prefix_diff.py`, a script that compares captured Claude API requests, runs three extra checks when the capture includes the on-demand compaction request itself (beta `compact-2026-09-04`). It checks that request's `system` and `tools` against the conversation's. It compares the `system` and `tools` of the adopting request, the first one to send the `compaction` block, against the compaction request. It also checks that the range of messages dropped from the history is the set of messages the compaction request carried.